Saving an idea for later, finding something on the content calendar, sorting posts by label and looking back over a post's version history are planning jobs that a social media team can hand to Claude. The Claude marketplace lists the Ordinal connector for them. Its tools named for ideas are `ordinal_create_idea` and `ordinal_manage_idea`, the one named for labels is `ordinal_manage_labels`, and those named for versions are `ordinal_list_post_versions` and `ordinal_get_post_version_content`.